**When the idea-generation skill applies**

The idea-generation skill in Anthropic's anthropics/financial-services repository is meant for three situations: looking for new investment ideas, running stock screens, or conducting thematic sweeps (research into which companies benefit from a theme). Its description lists the phrases that trigger it: "idea generation", "stock screen", "find ideas", "what looks interesting", "screen for", "new ideas" and "pitch me something".